**I assumed I have to run `build_manifest.py` first in the knowledge-wiki quickstart so that the document lists exist. Is that step required?**

It isn't. All five size-tiered document manifests already ship with the knowledge-wiki folder in anthropics/claude-quickstarts. The default tier's list, `manifest_core.json`, is a fixed list. `build_manifest.py` is an optional refresh that queries SEC EDGAR and rewrites the quickstart, mini, standard and full manifests, and it never touches core. If you choose to refresh, the order matters: run `build_manifest.py` before you fetch the filings with `fetch_data_room.py`, not after.